**How can I tell when one of my agent's subagents is done?**

*I'm building with the Claude Agent SDK, and my main agent hands work off to subagents. I'd like a log line each time one wraps up. Is there an event for that?*

Yes, the `SubagentStop` hook event. Hooks in the Claude Agent SDK are callback functions that run your code in response to agent events, and `SubagentStop` is the one for monitoring when subagents finish their work. A typical use is logging a summary on completion. In Python:

```python
async def subagent_tracker(input_data, tool_use_id, context):
    print(f"[SUBAGENT] Completed: {input_data['agent_id']}")
    return {}


options = ClaudeAgentOptions(
    hooks={"SubagentStop": [HookMatcher(hooks=[subagent_tracker])]}
)
```

The TypeScript SDK uses the same event name, `SubagentStop`, and the name is case-sensitive in both languages.